Priya's team has spent months tuning how Claude works in their repository from the terminal: written coding conventions, reusable procedures, automated checks. Now she is building a scripted agent for nightly maintenance, and she has started copying all of that into one long prompt string.

The copying is unnecessary with the Claude Agent SDK. It is built on the same foundation as Claude Code, so an SDK agent has access to the same filesystem-based features: project instructions (`CLAUDE.md` files and rules), skills, hooks, and more.

If Priya calls `query()` and leaves out the setting sources option (`setting_sources` in Python, `settingSources` in TypeScript), the agent reads the same filesystem settings as the Claude Code CLI. Those are the user, project, and local settings, the CLAUDE.md files, and the skills, agents, and commands in `.claude/`.